Claude doesn't read everything in a Skill at the start of a task. It begins with the metadata, meaning the description at the top of the Skill, and judges relevance from that. A match causes the full instructions to load, while a Skill that doesn't match goes no further than its metadata. Supporting reference files stay unloaded until the work calls for them. This three-step loading behavior of Claude Skills is called progressive disclosure.